A user who wants research on similar protocols without a drafted protocol ends up with one markdown file, `waypoints/research_summary.md`. It is written after Step 1 from the waypoint files (the workflow's saved data), and its key findings appear in a completion message. Only Steps 0 and 1 are executed, after which the user may go on to the full protocol or exit. This path is Research Only Mode of the clinical-trial-protocol-skill, in the anthropics/life-sciences GitHub repository.